**We only want vetted helpers. How do I keep an agent from inventing its own subagents or spinning up background runs once it leaves `coordinator`?**

Turn both off inside the update that moves the Claude Managed Agents (beta) agent to `multiagent_20261001`, because each is enabled when omitted:

```json
{
  "multiagent": {
    "type": "multiagent_20261001",
    "subagents": {
      "type": "enabled",
      "predefined_agents": [
        { "type": "agent", "id": "agent_01J8XkN5uT3vHpLqRfWdY2" }
      ],
      "inline_agents": { "type": "disabled" }
    },
    "workflows": { "type": "disabled" }
  }
}
```

`subagents.inline_agents` governs subagents the agent defines itself, and `workflows` governs workflow runs. Add `advisor` too if the agent has one. Disabling `inline_agents` while listing no agents returns a 400 error. For an agent with an advisor and no subagents, set `subagents` itself to `{"type": "disabled"}`.